Suppose a financial institution signs a data processing agreement (DPA) with an analytics vendor that receives nonpublic personal information (NPI) and leaves its Reg P notice unchanged. That is a gap. So are new NPI categories, sharing with non-affiliated third parties, and changed opt-out mechanics that the notice does not reflect. The document used for comparison is the GLBA initial and annual privacy notice (12 C.F.R. Part 1016, or the equivalent from the functional regulator). These checks apply when GLBA / Reg P appears in the regulatory footprint read by policy-monitor, a skill in the privacy-legal plugin of Anthropic's claude-for-legal GitHub repository.